**A brand-new subscription with nothing deployed**

For an internal tool that summarizes maintenance logs, a regional bus operator created a fresh Azure subscription and tried to connect it to Anthropic straight away. The access check passed, and then the link was refused.

The Verification Portal, where cloud accounts are linked, said "No Claude usage found in Microsoft Foundry for this subscription". The developer should leave the Azure setup untouched, because access was verified, and check that the company uses Claude in this subscription. If no Claude model is deployed there, she deploys one and links again. If a Claude model is already deployed, she contacts her account team.

One exception overrides these steps. A company whose own customers use Claude through its product shouldn't link again and should contact its account team. The bus operator's tool serves only staff, so deploying and relinking applies.